**Applying a theme each time a session begins**

Colors reach the Claude Desktop Code tab when a Claude Code mod (v2.1.324 or newer in that tab) hands over a built theme at session start. Build the theme at the top of the file: bring in the helper with `import { makeColors } from './make-colors.js'`, then destructure `const { theme }` from a `makeColors` call that receives your `label`, `light`, and `dark` colors. A hook then passes it as `colors` and continues with `next(e)`:

```javascript
export function register(on) {
  on('session.start', async ($, e, next) => {
    await $.theme.set({ colors: theme })
    return next(e)
  })
}
```

All of this goes in the mod's `hooks/register.js`.